For a command-line tool that onboards new engineers, a developer wants one command that asks an agent to summarize a repository, prints the answer, and exits cleanly whether the run finishes or fails.

Claude Managed Agents (beta) handles this through the session event stream. In the Python SDK, she opens the stream, sends a `user.message` inside the `with` block, and loops over incoming events:

```python
with client.beta.sessions.events.stream(session.id) as stream:
    client.beta.sessions.events.send(
        session.id,
        events=[
            {
                "type": "user.message",
                "content": [{"type": "text", "text": "Summarize the repo README"}],
            },
        ],
    )

    for event in stream:
        match event.type:
            case "agent.message":
                for block in event.content:
                    if block.type == "text":
                        print(block.text, end="")
            case "session.status_idle":
                break
            case "session.error":
                error_message = event.error.message if event.error else "unknown"
                print(f"\n[Error: {error_message}]")
                break
```

Each `agent.message` holds content blocks, and only `text` blocks are printed. The loop ends on `session.status_idle`, when the agent awaits input, or on `session.error`.